**Dropped environment variables and direct connections**

No error appears when environment variables supplied by a Claude Code self-hosted runner fail to reach `claude`, yet the runner's sessions can then open direct connections instead of going through the self-hosted Agent Proxy, which is in public beta. The fix is to forward the variables that the runner hands over. That requirement covers any wrapper script and any lifecycle hook that starts `claude`.